**I like reading a library's code before I depend on it. Where are Anthropic's SDK repos, and which languages exist?**

All of them are on GitHub under `github.com/anthropics/`, named `anthropic-sdk-` plus the language. Anthropic publishes SDKs for eight languages:

| Language | Repository |
| --- | --- |
| Python | `anthropic-sdk-python` |
| TypeScript | `anthropic-sdk-typescript` |
| Java | `anthropic-sdk-java` |
| Go | `anthropic-sdk-go` |
| Ruby | `anthropic-sdk-ruby` |
| C# | `anthropic-sdk-csharp` |
| PHP | `anthropic-sdk-php` |
| Rust | `anthropic-sdk-rust` |

Watch the C# entry, which is spelled out as `csharp`: the full address is `https://github.com/anthropics/anthropic-sdk-csharp`. Each repository also ships runnable programs under `examples/`, which show the exact syntax for that language.